A property-management firm has a Slack channel where staff post maintenance questions. A home-made bot tags Claude beneath each new post so that every question gets its own conversation.

The Claude Tag API, a beta open only to Claude Enterprise organizations, offers this as a value of `reply_mode`, the setting for how Claude takes part in a channel. The firm sends it in the `settings` object of Update Slack Channel:

```json
{"type": "thread"}
```

Called **Start a thread session for every top-level message** in claude.ai, this mode opens a session in a thread under each new top-level message from a workspace member. Some messages don't trigger one.

The mode might not be available to an organization. It is never available in code channels, in channels shared with another organization or across workspaces, or where Claude hasn't been used.